`onFileSendStart`, `onFileReceived` and `onFileTransferProgress` are the three `IMeetingChatCtrlEvent` callbacks that report file transfer in Zoom Meeting SDK chat. They take an `ISDKFileSender*`, an `ISDKFileReceiver*` and an `SDKFileTransferInfo*` respectively. The listener class in the Windows chat example of the Zoom plugin for Claude declares them together:

```cpp
// File transfer callbacks
virtual void onFileSendStart(ZOOMSDK::ISDKFileSender* sender) override;
virtual void onFileReceived(ZOOMSDK::ISDKFileReceiver* receiver) override;
virtual void onFileTransferProgress(ZOOMSDK::SDKFileTransferInfo* info) override;
```